An invoice-extraction service wants to absorb the cost of short demo runs while customers cover their own bulk jobs. Customers, for their part, ask how they can limit what the service spends on their behalf, or cut it off.

Linked billing, launched in beta on November 17, 2026 with the `user-profiles-billing-2026-10-01` beta header, let customers pay for an app's Claude usage through their own Claude organization. Once a customer had linked their organization, the developer chose who pays by setting `billing_policy` on each request to `/v1/messages` or `/v1/chat/completions`. Because the choice is per request, a demo run and a bulk job from the same customer can have different payers.

Customers got two controls in the Claude Console: setting a spend cap for the app and unlinking the app. The feature works for customers whose organization pays Anthropic directly for API usage.